A sweep or daily check across inventory can involve many SKUs, yet in the StockPilot workshop it is meant to yield just one notification. That message names the actioned SKUs plus any deferred ones and goes out a single time, when the work is finished. The low-stock alert template is not the format for this, since it is intended for single-SKU tasks. The guidance sits under the heading "Batch, don't spam" in the notify-templates skill.